**Half my team uses API keys with Claude Code and the others use various sign-ins. Who can hit the "Anthropic profile login expired" error?**

Only sessions whose active credential comes from an Anthropic credential profile can see it. A profile becomes the source in three ways:

* You select it with the `ANTHROPIC_PROFILE` environment variable
* Claude Code discovers it as the active profile in your Anthropic configuration directory
* Claude Code wrote it when you signed in without an API key

Sessions that authenticate with an API key, with a bearer token such as `ANTHROPIC_AUTH_TOKEN`, or through a third-party provider never see this message, so your API key users are unaffected. Anyone unsure of their setup can run `/status` to check the active credential source.